The skill `whatsapp-cloud-api-readiness` is part of Automations.app's WhatsApp Business Skills plugin, which is listed in the Claude marketplace. It performs a review of a WhatsApp Cloud API integration across five areas: the setup, permissions, webhook design, status handling, and staging readiness.